**How large a Claude Code conversation must be for idle compaction**

A conversation's context has to reach 200,000 tokens, by default, before Claude Code will compact it while you're away. You can choose another threshold, written as a positive whole number, but 100,000 is the floor: a smaller value such as `50000` is treated as `100000`. The environment variable that holds this number is `CLAUDE_CODE_IDLE_COMPACT_MIN_TOKENS`.